**Been integrating Zoom for years but never touched Zoom IQ. How do I spot its scopes, and why do some API names appear twice?**

Zoom IQ scopes start with `iq_`. In the classic OAuth scopes reference of the Zoom plugin (anthropics/knowledge-work-plugins), the Zoom IQ group includes the families `iq_account`, `iq_coaching`, `iq_comment` and `iq_conversation`, followed by suffixes such as `:read`, `:write` and `:admin`.

The doubled names are two versions of an API. Many Zoom IQ APIs are listed once in their current form and once tagged [Deprecated]. For example, `iq_coaching:read` shows both Get conversation scorecards and Get conversation scorecards [Deprecated]. The pairing is common but has exceptions: List scheduled meetings under `iq_conversation:read` has no deprecated twin.